A chief financial officer looks at a target's valuation ratio and asks whether it is high or low, and nobody can say because nothing sits next to it. The Corporate Development (Corp Dev) reference in S&P Global's tear-sheet skill states that "Peer context is essential, not optional." Its reasoning is that a company's multiples in isolation tell a corp dev team nothing; the team needs relative context to judge whether the target is cheap or rich versus its peer set. There is a fallback for missing data. If peer multiples are unavailable from the tools, the tear sheet shows the company's own multiples and lists selected peer names below the table for the reader's reference.